**One session ID in my Compliance API export returns a 503 about retention overrides "for this session". What do I do with it?**

Set that ID aside and keep exporting the others. On the retrieve and messages endpoints for local sessions (sessions run on users' machines), this `overloaded_error` means a retention or data-handling setting for the session couldn't be evaluated yet. It ends with "Try again later." and may persist for an extended period, so blocking on it would stall the export.

Record the skipped session ID and try it again on a later run. When you read its messages then, begin without the `page` parameter, because messages page cursors expire 24 hours after the first page of a walk.